The fto-triage skill in Anthropic's claude-for-legal ip-legal plugin has Claude build a claim-chart first pass for the 2–5 most plausible patents. The chart goes element by element against each independent claim of those patents. A literal read comes first. Doctrine-of-equivalents issues are flagged separately from that literal read, and indirect or divided infringement is flagged as well. The chart is preparation for patent counsel's review and does not amount to a freedom-to-operate opinion.